`Layout version` and `Contract version` are two integer header lines in the floor layout contract of Anthropic's claude-for-manufacturing plugin. `Layout version` begins at 1 and increases by 1 on every save; a layout section with no version line counts as version 1. `Contract version` is 2. If that line is absent, the layout is read as version 1, using the defaults that the contract lists under *Missing behavior*.

```
- **Layout version:** 1
- **Contract version:** 2
```